When a shell script should call Claude Code a single time and record what came back, it can obtain four things in machine-readable form: the result, the session ID, the usage, and the cost. The run has to be non-interactive, which is what the `-p` flag provides, and the format is selected with `--output-format`, set to either `json` or `stream-json`:

```bash
claude -p --output-format json "list the open TODOs" | jq -r '.result'
```